**Q: I'm pretty new to Claude Console and I'd like a script to fetch our IP allowlist. Do I have to create an Admin API key, or could my own key work?**

Your own key can work, under two conditions. In a Claude Console organization, the beta endpoint `GET /v1/organizations/ip_allowlist` accepts any of these credentials:

- an Admin API key;
- an OAuth access token with the `org:admin` scope;
- a personal key or service account key that isn't scoped to a workspace and whose linked account has the admin role.

For a personal or service account key, both conditions must hold, so a workspace-scoped key doesn't qualify even when its owner is an admin. Have the script send `anthropic-beta: admin-ip-allowlist-2026-10-22` with each request.